A month of traffic seems like the safe amount to export, thinks the maker of a screenwriting collaborator on Claude Mythos 5.2, whose long drafting sessions keep losing earlier reasoning.

Far less will do. Mythos 5.2 has preserved thinking, in which the Claude API accepts a replayed `thinking` block only when the system prompt, tools and preceding messages are unchanged. Ten to thirty captured conversations are enough to find the edits that break it, and the same set later serves as the test slice replayed against the API.

Coverage matters in choosing them. Where the product has these behaviors, the sample includes:

- one conversation long enough to trigger compaction or truncation;
- one in which a plugin or tool connects mid-session;
- one resumed from storage or after a restart.

The screenwriting app has no plugins, so its maker records a very long draft, a reopened draft and some normal sessions.